**Q: How do I get rid of a file I have stored with the Claude API?**

Send an HTTP `DELETE` request to `/v1/files/{file_id}`, replacing `{file_id}` with the ID of the file you want removed. This is the Delete File endpoint of the Claude API's Files API, and it appears in the beta part of the API reference.

The HTTP method carries the action, so the URL needs no word like "delete" or "remove" in it. For a file whose ID is `file_011CNha8iCJcU1wXNR6q4V8w`, the request line is:

```
DELETE /v1/files/file_011CNha8iCJcU1wXNR6q4V8w
```

On Anthropic's own API host, the full address is `https://api.anthropic.com/v1/files/` followed by the file's ID.